**What's the actual engineering deliverable for an Inference hooks integration?**

A server. Developing an Inference hooks integration means building the AI security server that the feature calls for allow or deny verdicts on what your organization chooses to check, which by default is prompts and tool calls. The feature is limited to Claude Enterprise organizations.

Your server must accept verdict requests at an `https://` URL on port 443, on a publicly routable host, reachable without redirects. Anthropic's network policy blocks reverse-tunnel hosts such as ngrok, so host it on a domain you control, even for testing. Connecting the finished server happens in claude.ai and requires the `organization:manage` permission, which only the Owner and Primary owner roles hold. The Admin role lacks it.